A data analyst at a media company plans a weekly summary of Zoom usage covering recordings, dashboards, reports, groups and chat channels. A colleague also hopes to modify some of those items through the same interface.

According to the GraphQL reference in the Zoom plugin, a partner-built plugin in Anthropic's knowledge-work-plugins repository, the beta Zoom GraphQL API lists no mutations (operations that change data) for any of these five entities. Query support, meaning reading, differs among them. Cloud Recordings and Dashboards have full query support. Chat Channels, Groups and Reports have only partial query support.

The analyst can read Cloud Recordings and Dashboards through GraphQL, and should check whether the data he needs from Chat Channels, Groups and Reports falls within the partial coverage. His colleague's changes are not offered through GraphQL for these entities while the beta stands as described.